**Giving an end customer their own bucket and key**

End customers in a platform's project ordinarily share its bucket and key for each region, but one customer may need their own. On Claude Models on Google Cloud (Google managed) with Enterprise Frontier Safeguards (EFS, in beta), the platform begins by getting the complete steps from its account team. In this arrangement the customer's bucket receives their Safety Cases, the cases raised for possible misuse. Both the key and the bucket are set on the customer's user profile, and the tool for that is the beta data controls API.